National Coverage Determinations (NCDs) are national-level Medicare policies that apply uniformly across all states. That description comes from the Healthcare MCP Tool Reference, a quick guide included with the Prior Authorization Review Skill in Anthropic's anthropics/healthcare GitHub repository. The CMS Coverage MCP connector searches NCDs with a dedicated tool, `cms_search_ncds`.